**Q: My variance slides from Claude Cowork are decent, but I want a different chart and less clutter. Tips?**

Two additions to the prompt help. First, specify the chart type, so you get the one that survived your last board review:

```
Use a waterfall on the drivers page
```

Second, ask for speaker notes:

```
put the supporting detail in the notes pane, not on the slide
```

That second line keeps the page clean while the backup detail stays one click away. Add both to the prompt you give Claude Cowork when it builds the headline, drivers and outlook slides from your variance workbook.